**Splitting quality review between a model and attorneys**

*Our attorneys have maybe a day to spare. How should I divide the judging of Claude's legal summaries between them and automation?*

Two kinds of judge are available. LLM-based grading uses a model such as Claude to evaluate each summary against a scoring rubric. You tailor the rubric to your needs, with factors such as accuracy, completeness and coherence.

Human evaluation puts legal experts in that role. Besides writing reference summaries, they can assess the quality of the generated ones. Expert review is expensive and time-consuming at scale, so it's often done on a few summaries as a validation check before deploying to production.

With a single day available, one workable split is rubric grading across your test summaries and attorney review of a small sample ahead of launch.